**An answer from another model stays in the history**

If a different model than the one requested writes a reply on a Claude API message thread (beta), that reply isn't lost. The SDK thread helper keeps it, then includes it with the rest of the conversation in a new create request on the following turn, without first waiting for a 404 error. The developer's `model` and `fallbacks` settings go along unchanged. The helper recognizes the case by the `fallback_message` entry in the response's `usage.iterations`. Refused turns, in contrast, are dropped.